To try both ends of an eval's cost before paying for the whole set, Claude picks the cheapest task and the likely heaviest, running the first twice and the second once. A heavy task is one that belongs to the agent reading the most, as shown in the `context_read` column of the inventory. Anthropic's single-agent-loop-kit skill, in its baseline step, runs these as a separate variant called `probe`.